The head of a customer support team learns software best by watching it run, and she usually leaves presentations with questions that nobody had time to take. Before giving up part of an afternoon, she wants to know whether a session about Claude will be slides alone or will include something she can watch and respond to.

The format that Anthropic announced for the webinar "Claude Rearview Roadmap Review: October 2026" addressed both points. One launch was to get a full live demo showing how it works end to end, meaning from start to finish. The session was also to include 15 minutes of open Q&A. Since the webinar was listed for 2:00 to 2:45 PM PT on Oct 22, 2026, questions would take a third of the time. Only one launch was promised the full demo, so she could bring questions about others to the Q&A.